**Which Telegram plugin changes need a restart**

Changing who may message a Telegram bot in Claude Code applies right away, while changing the bot's token does not. Access rules edited with `/telegram:access` live in `access.json`, which the server of the Telegram plugin (Anthropic's claude-plugins-official repository) loads again for each incoming message. The token lives in `.env`, which is loaded a single time when the server boots. For that reason `/telegram:configure` instructs Claude, after saving a token, to tell the user to restart the session or run `/reload-plugins`.